Adwoa maintains deployment scripts for a small logistics company. She wants one local program that lets her message her Claude Code session, receive answers, ignore strangers, and approve tool use while she is away from the terminal. A Claude Code channel fits: it is an MCP server that pushes outside events into a session. A single Bun file, `webhook.ts`, can carry all three extensions she needs:

- a reply tool, which Claude calls to send messages back
- sender gating, which rejects anyone not on an allowlist
- permission relay, which forwards tool approval prompts to the remote side

```ts
capabilities: {
  experimental: { 'claude/channel': {}, 'claude/channel/permission': {} },
  tools: {},
},
```

The file alone is not enough. She also needs the project setup and the `.mcp.json` entry that the basic webhook receiver uses. Channels are in research preview, and Team and Enterprise organizations must explicitly enable them.